While reviewing a spend report, Luis, an IT manager at a hotel group, finds a blank cap on one colleague's daily row. He wonders whether that person can spend without any ceiling.

That conclusion doesn't follow. In the `anthropic_effective_spend_limits` data source of the Anthropic Terraform provider (public beta), `items.amount` is the effective limit for the row. A `null` value means no limit applies for that row's `period`. Each period resolves independently, so a weekly or monthly limit may still cap the same member. Luis should check the person's other rows before raising an alarm.

When `amount` is set, it is a non-negative integer decimal string in the minor unit of `currency`, which is cents for USD. In a USD organization, `"10000"` therefore means $100.